# Configuration review: a proposed Claude Code setup in Claude for Government

An administrator submitted these **Config** page values for Claude for Government, where Claude Code is in early access. The stated aim was to let developers use any plugin while keeping all shell commands to approved hosts.

```
Plugin sources: Any source
Let members add plugin marketplaces: off
Let members add their own plugins: off
Sideloaded plugins: Blocked
Opening from the browser: Blocked
Shell command sandbox: On
```

**Plugin sources.** This setting names the marketplaces members can install Claude Code plugins from. **Any source** pairs with a **Blocked plugin sources** list; the alternatives are **None**, the default, and **Approved sources only** with an **Approved plugin sources** list.

**The two Integrations switches undercut the aim.** Because **Let members add plugin marketplaces** is off, members can install only from marketplaces allowed by **Approved plugin sources**, despite **Any source**. Because **Let members add their own plugins** is off, they cannot add a marketplace from a local file or folder.

**Sideloaded plugins** is at its default. Members cannot load plugins, agents, or connector files with a command-line flag; the setting applies only to the command-line tool.

**Opening from the browser** is also at its default, so Claude Code does not set itself up to open from links in web pages and editors with a prompt filled in.

**Shell command sandbox** delivers less than "all shell commands." **On**, changed from **Left to the device**, works in the command-line tool on macOS, Linux, and WSL devices that can run the sandbox, holding sandboxed commands to the **Allowed network hosts** list. Commands can run outside the sandbox on a device that cannot run it.